**My users share movie clips and animations rather than slides. Does the Zoom Video SDK for Web have a setting for that kind of content?**

Yes. Calling `enableOptimizeForSharedVideo(true)` on the media stream optimizes a screen share for video content such as movies and animations. Two companion methods report on it, and their names are easy to mix up. `isSupportOptimizedForSharedVideo()` tells you whether the optimization is supported, whereas `isOptimizeForSharedVideoEnabled()` tells you whether it is currently switched on.

```javascript
await stream.enableOptimizeForSharedVideo(true);

const isOptimized = stream.isOptimizeForSharedVideoEnabled();
const isSupported = stream.isSupportOptimizedForSharedVideo();
```

Only the enabling call is awaited in the partner-built Zoom plugin's screen-share guide; the two checks are called directly. The `stream` variable holds the result of `client.getMediaStream()`.